Field technicians at an elevator maintenance firm leave remarks on support tickets, and their dispatcher often has to add a remark, fix a wrong part name in one, or remove a duplicate. He wants to know whether Claude's tools can reach those remarks. The Zoho Desk plugin for Claude handles ticket comments with five MCP tools. Adding a comment uses `createTicketComment`, and changing one uses `updateTicketComment`. Two tools retrieve comments, the plural `getTicketComments` and the singular `getTicketComment`. The fifth, `deleteTicketComment`, removes a comment. For the wrong part name, the matching tool is `updateTicketComment`, and for the duplicate it is `deleteTicketComment`. The latter is a different tool from `deleteTicket`, which the same Zoho Desk plugin lists for deleting a ticket.